**Security tasks and the Powered by Claude products that address them**

For self-guided security insight inside the Aurora Platform, drawing on its data lake and the expertise of global security operations centers (SOCs), claude.com's Powered by Claude directory lists the Arctic Wolf AI Security Assistant. Full automation of the Vulnerability Management lifecycle is the claim of Cogent, self-described as the world's first AI Taskforce for enterprise cybersecurity teams. Analyzing findings, ranking validated risk, producing guidance and mobilizing fixes is the stated work of a coordinated team of AI agents from HackerOne named Hai.